**Why "Image to CAD" suits a workflow**

"Image to CAD" is an example app built with Claude that converts an image of a metal part into a STEP file, an industry standard for 3D models. It suits a workflow, a predetermined series of calls to Claude, for two reasons. The developer has a pretty good idea of exactly what to do when a user supplies an image file. The developer can also easily write the whole process out in code as a predefined series of steps.